**Q: My Claude app does two things: it returns an invoice summary that my backend reads, and it calls a `create_ticket` tool. Is there one switch that keeps both on schema?**

You need two settings, one for each job. Structured outputs in the Claude API consists of two features:

- **JSON outputs**, set with `output_config.format`, control the format of Claude's response. Use this for the invoice summary that your code parses.
- **Strict tool use**, set with `strict: true`, holds a tool's inputs to that tool's schema. Use this for `create_ticket`.

Ask who consumes the JSON: a parser reading the reply needs the first, and a function receiving tool arguments needs the second. One exception applies to both: in a CMEK organization, neither is available for Claude Fable or Claude Mythos models.